**We resell Claude two ways: a hosted API that our servers run, and agent sandboxes that run whatever the agent writes. One billing approach for both?**

Probably two. Linked billing, part of the Claude Platform OAuth beta, gives you two ways to bill a customer, and the choice turns on who runs the calling code. For the hosted API, where your own back end sends every customer-billed request, bill customers as your operator service account; no per-customer credentials are needed. For the sandboxes, or any single-tenant deployment where code you don't fully control calls Claude for one customer, hand over that customer's own OAuth access token. It can bill that customer and no other, so a bug or leak in that code stays confined to them.